**I've been burned by opaque ROI numbers before. I heard the Claude Code value figures in Claude Enterprise show their math. True?**

That's right. The value tab for Claude Code, which Anthropic announced on July 2, 2026 as part of the Claude Enterprise admin console, displays every formula it uses, and the inputs to those formulas are adjustable. The tab summarizes usage and cost data so that admins can understand the value of Claude Code at a glance. It produces three estimates: productivity lift, cost per commit and annual value. These figures are estimates, and an admin who disagrees with an input can change it in the tab.